# Troubleshooting the User Profiles API: three things to check

These cases concern the Claude API's beta User Profiles API, where a user profile represents one of a platform's end customers. The first two involve eligibility lists, versioned lists with a file per version, whose endpoints are open only to platforms that Anthropic has approved for this.

**Symptom: you can't tell whether your eligibility list is still the newest.**
Call `GET /v1/user_profiles/eligibility_lists` with `limit=1`. Versions of the list that `policy` names are returned newest first, so the result is the latest one. Its `id`, set against the `id` you hold, shows whether the newest version has changed.

**Symptom: a downloaded file doesn't match its version.**
The file comes from `GET /v1/user_profiles/eligibility_lists/{eligibility_list_id}/content`. Each copy should be checked in two ways: its length against `file.size_bytes` and its SHA-256 against `file.sha256`, both taken from the version. A mismatch in either one calls for a fresh download.

**Symptom: a program reads `null` in `BetaUserProfilePrograms`.**
This object shows a profile's standing in each program, meaning each set of capabilities or exemptions that Anthropic approves for the entity. A `null` has three possible explanations:

1. The response at hand does not report that program.
2. Your organization is not entitled to read programs.
3. The profile has no status in the program.

Retrieving the profile with `GET /v1/user_profiles/{user_profile_id}` reports every program. If the value is still `null` there, the second or third explanation remains.